The next capital call is most likely to come from whichever fund holds the biggest portion of a household's remaining unfunded commitment, so that fund is singled out for watching against cash. A different question is whether one manager, one strategy or one vintage year has grown into an outsized part of the alternatives book. These two checks are the unfunded concentration flag and the concentration flag, both raised by the alts-brief skill in Anthropic's Claude for Financial Advisors plugin.